The stdio transport, short for standard input and output, is one of MCP's two main transports, meaning ways for an app and an MCP server to exchange messages. In the MCP Python SDK, it is what `mcp.run()` uses when the call names no transport:

```python
if __name__ == "__main__":
    mcp.run()
```

With stdio, Claude Code starts the MCP server on your computer for each session, and only you can use that server.